**SDK thread helper: recovery from a `404`**

The thread helper in Anthropic's SDK handles one consequence of changing user profile IDs in a Claude API message thread. When the `anthropic-user-profile-id` header switches to or from a `passthrough` ID (one for a company that buys API access from you), a request to continue the thread returns `404`. The helper responds by replaying the conversation in a new thread. Using a single `passthrough` ID for all requests in the conversation prevents the switch in the first place.